# Scenario: a contractor leaves while their agent is still running

On a contractor's last day, an administrator removes their Google Cloud access. The contractor had built a report-writing agent with Claude Managed Agents, a beta feature on Claude Models on Google Cloud (Anthropic managed). One session is in the middle of a task, and a scheduled deployment, which starts sessions on a schedule, is due to run again tonight.

The removal was the right way to handle the person, because Google Cloud IAM controls access on this platform. While the contractor held an IAM role, it applied to every workspace in the Google Cloud project, so the administrator should look through all of those workspaces for work the contractor started.

The agent is a separate matter. Revoking Google Cloud access leaves the running session running and leaves the deployment scheduled. Each needs a Managed Agents control.

**For the live session,** the administrator sends a `user.interrupt` event by itself. The model response stops immediately, although a tool call that is already running can complete first. The session goes `idle` unless a workflow run keeps it `running`, and the interrupt ends no workflow run. Anything the agent has already done or sent, such as a report it delivered an hour ago, stays that way.

**For tonight's run,** there are two options:

- Pause the deployment if a colleague might take it over. No new scheduled run starts, but manual runs are still allowed.
- Archive the deployment if the reports are finished for good. The schedule ends permanently.

Neither option reaches a session that has already started, which is why the interrupt is needed whichever one the administrator picks.